**Can a plugin bring its own remote MCP server into Claude Desktop?**

*I'm new to administering Claude Desktop on 3P. One of our plugins needs to talk to a remote MCP server. Can the plugin carry that itself, and where would people see it?*

Yes. In Claude Desktop on 3P, a plugin can declare remote MCP servers in its `.mcp.json` file, and the app lists each declared server as a connector. When the plugin comes from one of your organization's marketplaces, or a user added it, Claude can use those servers in the tasks, chats, and Code sessions that load the plugin. Plugins placed in the `org-plugins/` directory are a separate case with their own instructions for declaring servers.